**Mid-session model switching in Claude Code**

Switching models mid-session in Claude Code keeps the conversation intact, so nothing said earlier is lost when a different model takes over. The switch is made with this command:

```
/model
```

A common way to use it is to plan with Opus and then execute with Sonnet. Opus costs several times more per turn than Sonnet, so the pattern reserves the pricier model for the planning stage.